In the 2026 Agentic Coding Trends Report, Anthropic predicted a change in the role of the software engineer. Engineers who wrote every line of code only a few years earlier would increasingly orchestrate long-running systems of agents. Those agent systems would handle implementation details, so that the engineers can focus on architecture and strategy.